Managing Zoom whiteboard projects involves five APIs. Three act on the project itself by creating it, updating its basic information or deleting it, and two change what it holds by moving whiteboards to it or removing whiteboards from it. The classic OAuth scopes reference of the Zoom plugin for Claude, in anthropics/knowledge-work-plugins, assigns all five to the user scope `whiteboard_project:write` and also to the account scope `whiteboard_project:write:admin`.